# Administrator's briefing: runners, cloud sessions and Code Review in Claude Code 2.1.319

People who operate a self-hosted runner, support cloud sessions or manage Code Review for Claude Code should know four changes dated November 6, 2026, all from version 2.1.319.

**Checkout folders on the self-hosted runner.** `CLAUDE_RUNNER_CHECKOUT_PATH` was changed to give every repository in a session a folder of its own. When a folder name was already in use within the session, the next one received a suffix: `-2`, then `-3`, and onward. Three repositories that would each use the folder name `api` end up like this:

```text
api
api-2
api-3
```

**Debug logs on the self-hosted runner.** The upload of a session's debug log at the end of the session was removed. To investigate a failed session, look on the runner host, where its log stays unless `--remove-session-state` is set.

**Repeat permission prompts in cloud sessions.** If a cloud session moved to a new worker and its deny and ask rules couldn't all be preserved, its session-scoped allow rules were dropped. Users who report being asked a second time for something they had allowed in that session may be seeing this behavior.

**Unlinking a GitHub organization in Code Review.** Unlinking began to switch off that organization's All repositories setting as well. Linking the organization again did not restore it; the setting remained off until someone turned it back on. Add that step to any procedure that unlinks and relinks an organization.